**Finding the compatible Claude Code CLI version from code**

A script or tool may need to know which Claude Code CLI version goes with an installed copy of the TypeScript Claude Agent SDK. Release 0.2.6 made that information readable by programs by recording it in the SDK's `package.json` file. The field added to hold it was `claudeCodeVersion`.